`Anthropic.Bedrock` is the C# package for Claude in Amazon Bedrock (the `bedrock-mantle` endpoint), added with `dotnet add package Anthropic.Bedrock`. It provides `AnthropicBedrockMantleClient`, which accepts a region through `AwsRegion`. A request goes through `client.Messages.Create`, and the reply text is in the items of `message.Content` whose `Value` is a `TextBlock`.

```csharp
using Anthropic.Bedrock;
using Anthropic.Models.Messages;

var client = new AnthropicBedrockMantleClient(new() { AwsRegion = "us-east-1" });

var message = await client.Messages.Create(new()
{
    Model = "anthropic.claude-opus-5-5",
    MaxTokens = 1024,
    Messages = [new UserMessageParam { Content = "Hello, Claude" }],
});

foreach (var item in message.Content)
{
    if (item.Value is TextBlock block)
    {
        Console.WriteLine(block.Text);
        break;
    }
}
```